To layer your own instructions on top of those the server sends to sessions in a Claude Code self-hosted environment (public beta, Team and Enterprise plans), write them in the runner image's `CLAUDE.md`. The runner seeds that file into the user-level config of every session. A second prompt file doesn't achieve this on runners at v2.1.281 or later, because only the last occurrence of a prompt file flag counts and each holds one value. Your file's contents would take the place of the server's appended instructions if the wrapper script put `--append-system-prompt-file <path>` after `"$@"`.